**Q: What's the setting that picks between failing and dropping when a Claude thinking block no longer matches the history? Exact name and values, please.**

It is `prefix_mismatch_behavior`, nested under `thinking.block_binding` in a Messages API request, and it must be spelled exactly that way. Two values exist. `"error"` fails the request, and `"drop_block"` removes the mismatched reasoning after the edit point.

```json
"thinking": {"type": "adaptive", "block_binding": {"prefix_mismatch_behavior": "error"}}
```

The field controls preserved thinking, the check on models such as Claude Fable 5.2 that ties each thinking block to the conversation before it. It is in beta and needs the header `anthropic-beta: thinking-binding-controls-2026-08-01`.